`GET /v1/organizations/cost_report` is the Claude Admin API's legacy cost report. It is daily and stops at the last UTC midnight. Unlike the legacy `usage_report/messages`, it leaves out Priority Tier costs. Since it never includes the current UTC day, today's dollars come only from the beta endpoint `/v1/organizations/analytics/cost`, up to that response's `data_refreshed_at`, the marker for where complete data ends.